**`webEndpoint` and `assetPath` in Component View**

`webEndpoint` and `assetPath` are two string options of `client.init()` in Component View, the embeddable integration of the Zoom Meeting SDK for Web. The zoom-meeting-sdk-web skill, part of the Zoom plugin for Claude, places both under its heading for Zoom for Government (ZFG). `assetPath` sets a custom path for the AV libraries, which applies when they are self-hosted.

```javascript
await client.init({
  zoomAppRoot: HTMLElement,
  // For ZFG
  webEndpoint: string,
  assetPath: string,   // Custom path for AV libraries (self-hosting)
});
```